Lucía looks after an open-source library and wants a recurring job to run against its repository in the cloud. She uses `/schedule` in Claude Code to create a cloud scheduled task, and partway through she sees `GitHub isn't connected to your Claude account` along with her repository's name. She assumes she has to start over.

She doesn't. With `/schedule`, the message is a setup note that names the repository, and it doesn't block creating the task. That differs from starting a cloud session from a local repository with something like `/autofix-pr`, where the same message means the launch was refused. To deal with the note, Lucía can run `/web-setup` to connect her GitHub CLI login to her Claude account, or connect an account at https://claude.ai/connect-github.